**Q: I matched `anthropic.ContentBlockDeltaEvent` in my stream loop and expected the words right there. Why do examples have a second switch?**

Matching the event type is only the first step. In the Anthropic Go SDK, the event's `Delta` also has to be resolved to its concrete type, and the new text is found on `anthropic.TextDelta`. That gives two nested type switches, each using `.AsAny()`:

```go
for stream.Next() {
	event := stream.Current()
	switch eventVariant := event.AsAny().(type) {
	case anthropic.ContentBlockDeltaEvent:
		switch deltaVariant := eventVariant.Delta.AsAny().(type) {
		case anthropic.TextDelta:
			print(deltaVariant.Text)
		}
	}
}
```

The outer switch selects content block delta events, and the inner one selects text deltas. `deltaVariant.Text` is the incremental piece to print. The `stream` value comes from `client.Messages.NewStreaming`.